Every day, Lucía relies on one connected MCP server in Claude Code for her issue tracker. She wants its tools ready at all times, and she is tired of the server staying disconnected after a brief hiccup at launch.

Claude Code 2.1.121 covers both wishes. It added the `alwaysLoad` option to MCP server config. When `alwaysLoad` is `true`, all tools from that server skip tool-search deferral and are always available. The option belongs to an individual server's config, so Lucía sets it to `true` on the issue-tracker server.

The startup problem was handled in the same release. MCP servers that hit a transient error during startup now auto-retry up to 3 times instead of staying disconnected.